**Q: My team uses Claude Code every day and I have no visibility into it. Is there a way to see who's using it, what it costs and which tools it runs?**

Yes. Claude Code can export telemetry through OpenTelemetry (OTel), which lets an organization track Claude Code usage, costs and tool activity across its users. The data comes in up to three forms. Metrics are sent as time series data over the standard metrics protocol. Events are sent over the logs/events protocol. Distributed traces are also available through OpenTelemetry, but they are optional. You configure the export with environment variables, starting with `CLAUDE_CODE_ENABLE_TELEMETRY=1`, and then look at the data in the backend that receives it.